Called on a new stream created with `tools:`, `stream.each` yields two kinds of events in the Anthropic Ruby SDK: the raw events of the Claude API stream and the helper events that the SDK adds. Since both pass through one block, `event.is_a?(...)` filters them by class. The example keeps only `Anthropic::Streaming::InputJsonEvent`, whose `partial_json` is a fragment of tool input.

```ruby
stream.each do |event|
  print(event.partial_json) if event.is_a?(Anthropic::Streaming::InputJsonEvent)
end
```